A QA lead keeps her team's checks in a long spreadsheet, where some rows are half written and others describe screens that were removed months ago. She is comparing testing tools and wants to know what she could do with individual checks and with larger plans.

Qlane, a Claude marketplace connector that runs an app and tests it in a real browser, lists eight tools in this area.

For test cases:

- `create_test_cases`
- `draft_test_cases`
- `get_test_case`
- `get_test_case_drafts`
- `list_test_cases`
- `archive_test_case`

For test plans:

- `create_test_plan`
- `get_test_plan`

The names cover creating, drafting, fetching, listing and archiving cases, plus creating and fetching a plan. Qlane's listing also says that a user can turn a diff, meaning a set of code changes, into a test plan.